**Q: I only changed a header on my MCP server while a task was running, yet Claude Code complains about a "different transport". I thought that meant switching protocols.**

The message covers connection settings more broadly. An MCP task is a long tool call that runs as a job on the server, and Claude Code can show a message on it beginning `server '<name>' was reconfigured to a different transport since this task was created`.

To fix it, restore the server's earlier connection settings, such as the URL, command, args, env, headers, or timeout, and then resume the session again. In your case, put the header back as it was. The job may still be running while the message shows in `/tasks`, and the message stays on the entry even after contact returns.